Before putting an agent on fast mode, a developer using Claude Managed Agents (beta) should check that the model supports the mode there and account for its premium pricing. The change itself is small. This Python SDK call creates an agent on `claude-opus-5-5` with fast mode enabled:

```python
agent = client.beta.agents.create(
    name="Coding Assistant",
    model={"id": "claude-opus-5-5", "speed": "fast"},
)
```

The switch is the `speed` key of the `model` object, set to `"fast"`.